**My example notebook for the Claude Cookbooks needs an API key. Can I paste mine in and commit it so the notebook runs?**

No. The security rules in the Claude Cookbooks contributing guide (CONTRIBUTING.md in anthropics/claude-cookbooks) say never to commit API keys or secrets, and to use environment variables for sensitive data. The guide's notebook best practices show how to read the key from the environment:

```python
import os
api_key = os.environ.get("ANTHROPIC_API_KEY")
```

With this pattern the notebook contains only the variable name `ANTHROPIC_API_KEY`, and the key's value stays out of the notebook's code. For local setup, the guide has you copy `.env.example` to `.env` and add your Claude API key to that file.